Redirecting every SDK call and `ant` command in a terminal to your own Claude Managed Agents server takes two exported values, an address and a server API key. Afterward, a Python client created as `Anthropic()` talks to the self-hosted server, and so does a command like this one:

```bash
ant beta:agents list
```

The redirection has a side effect, because Claude Code and `docker compose` look at the same settings. Give the server a terminal of its own and run those two tools elsewhere. The address belongs in `ANTHROPIC_BASE_URL`, and the key belongs in `ANTHROPIC_API_KEY`.